An IT administrator at a game studio supports three developers whose Claude Code sessions stopped finding files. One works on a Mac, one on Ubuntu and one on Arch. The bundled `ripgrep` binary in Claude Code may not run on their systems, so each needs the platform's own `ripgrep` package.

On macOS:

```bash
brew install ripgrep
```

On Ubuntu or Debian:

```bash
sudo apt install ripgrep
```

On Arch:

```bash
pacman -S ripgrep
```

The package name is `ripgrep` in all three commands; only the package manager differs. After installing, each developer sets `USE_BUILTIN_RIPGREP` to `0` in the shell environment or in the `env` block of `settings.json`, so that Claude Code uses the system copy rather than the bundled one.